**Q: If one of my self-hosted Claude Code runners dies mid-task, does another pick up the session instantly?**

Not instantly. In a Claude Code self-hosted environment (public beta on Team and Enterprise plans, off by default), Anthropic's control plane queues each session. A runner with free capacity claims it and holds a lease on it, clones the repository, and spawns a child Claude Code process that streams events back over HTTPS. The runner keeps polling meanwhile, and every poll refreshes the lease and doubles as the heartbeat.

Once polling stops, the lease lapses after about 60 seconds. The server can then take a few minutes, and sometimes longer, to requeue the session for another runner.